"Zero Trust for AI Agents" is a security guide from Anthropic. Its closing part, titled "From principles to practice", argues that AI agents face unique threats, ones that differ from the threats facing traditional IT. The guide's answer is Zero Trust, which it presents as the framework for addressing those threats and summarizes as verifying every agent action, granting the minimum necessary permissions, and containing damage when a compromise occurs.